`openshell-policy/` is a directory that sits beside the NVIDIA OpenShell demo in the self-hosted sandboxes folder of anthropics/claude-quickstarts. It is a policy hook, the kind of program that decides a Claude Managed Agents session's sandbox policy through `ON_WORK_HOOK`. It grows, promotes and shrinks the policy of each kind of agent inside a signed ceiling, and `openshell-prover`, OpenShell's tool for comparing a policy against a boundary, decides every change.